**Tools for context, literature and model comparison**

Re-explaining a research program to Claude is avoided with a workspace that already holds that knowledge. Keeping up with the literature is handled by an agent that locates new papers in the field and sends a weekly report. Judging a newly released model is done with a benchmark of five tasks. Scientists build all three in the Claude Academy course AI Fluency for Scientists (beta).